Code in a `<script type="module">` can run before the CDN build of the Zoom Video SDK has loaded. The remedy is to poll at 100 ms intervals until the `WebVideoSDK` global is defined, giving up with the error "SDK failed to load" once the timeout, 10,000 ms by default, has passed. The partner-built Zoom plugin's `build-zoom-video-sdk-app` skill packages this as `waitForSDK()`:

```javascript
function waitForSDK(timeout = 10000) {
  return new Promise((resolve, reject) => {
    if (typeof WebVideoSDK !== 'undefined') {
      resolve();
      return;
    }
    const start = Date.now();
    const check = setInterval(() => {
      if (typeof WebVideoSDK !== 'undefined') {
        clearInterval(check);
        resolve();
      } else if (Date.now() - start > timeout) {
        clearInterval(check);
        reject(new Error('SDK failed to load'));
      }
    }, 100);
  });
}

await waitForSDK();
const ZoomVideo = WebVideoSDK.default;
```